What does a metric mean, where does the loop stand, and what has happened so far? During eval hill-climbing of a Claude-powered app (rounds of code changes scored on a fixed eval), each question has a file directly under `.claude/hillclimb/<flow>/`. Metric definitions, written as free-text markdown and rendered by the full viewer, belong in `metrics.md`. Loop state and report configuration are stored in `_state.json`. The executive summary that the model writes afresh after each round is `narrative.md`.